**Terminal counters on a one-shot self-hosted environment**

`sessions_completed_total`, `sessions_failed_total` and `sessions_interrupted_total` are the terminal counters of the Claude Code self-hosted runner: they increment only when a session ends. On a one-shot environment, meaning `--capacity 1` with the default `--drain-grace-sec 0`, each runner process exits moments after its single session finishes. The increment happens right before that exit, so a Prometheus scrape every 15 to 60 seconds rarely catches it before the runner's series disappears. Claude Code self-hosted environments are in public beta on Team and Enterprise plans.